**`thread_fingerprint_mismatch` and the `fallbacks` parameter**

`thread_fingerprint_mismatch` is the code on the 400 error that a continue request gets when it introduces `fallbacks` to a message thread created without it, or omits `fallbacks` from a thread created with it. `fallbacks` enables server-side fallback, which works with message threads (beta) on the Claude API. Whether the parameter is present is settled at thread creation: every request of the thread carries it, or no request does. Only its presence is fixed. What you put in `fallbacks` may differ from one request to the next.